Text appearing on screen token by token does not guarantee that a Claude API response will finish. Safety classifiers check responses as well as requests, so the decline can come once output is visible. The app should then drop the partial output and present the explanation or its own message. Claude Platform refers to these cases as streaming refusals, and streaming code must handle them.